An on-call engineer at a furniture retailer is paged because support agents cannot join customers' shared sessions. He did not build the feature and needs a short list of things to check first.

The feature runs on the Zoom CoBrowse SDK, and the cobrowse-sdk troubleshooting guide in the Zoom plugin, a partner-built Claude plugin, gives four quick diagnostics:

1. Ensure the SDK script or package is loaded.
2. Verify role-specific JWT generation on the server, meaning the tokens that the server mints for each role.
3. Validate token expiry and clock skew, the difference between the clocks of the machines involved.
4. Confirm the session PIN flow between customer and agent.

The fourth check matters because, according to the guide, the customer's share creates the PIN and the agent joins with it. After these four, he can move on to the guide's entries for specific symptoms.